After a bulk run, a concert-ticketing site finds blank blurbs on a few dozen event pages. Its script treated the finished Claude job as a total success and never inspected individual items.

In the Message Batches API, every retrieved request carries its own `result` field with one of four values: `succeeded`, `errored`, `canceled` or `expired`. An `errored` result comes with additional error information that helps explain the problem. The failure of one request doesn't affect the processing of the others, which is why most blurbs arrived intact.

The fix has three parts. The script monitors the batch's processing status regularly. It reads `result` for each request and publishes only those marked `succeeded`. It also gains retry logic for failed requests, using each request's `custom_id`, the unique identifier set at submission, to find the events that still need text.